Dana, a support team lead whose company uses Claude on an Enterprise plan, installed a useful plugin from a marketplace. She clicks **Share** to hand it to three new hires, but all she can get is a link to the plugin's page.

This is expected in the Claude apps. A member can share only a plugin they created or uploaded themselves. A plugin added from a marketplace, or one that the organization provides, isn't shareable by the member. When **Share** appears on a plugin like that, it does one of two things: it copies a link to the plugin's page, or it shows who has access. Had Dana made or uploaded the plugin herself, **Share** would normally let her add each new hire by name or email address, on a Team or Enterprise plan.